Marcus, a backend engineer, watches the console while a tool test runs and notices lines like "Processing task 3/8" arriving strictly in order. He wonders whether something is blocking concurrency or whether this is the intended design.

In the Claude Cookbook "Tool evaluation" notebook (Python, September 10, 2025), it is the design of `run_evaluation`, the function that scores a set of tools against an XML task file. It first reads the tasks with `parse_evaluation_file`, then walks through them one at a time in a plain loop:

```python
tasks = parse_evaluation_file(eval_file)

results = []
for i, task in enumerate(tasks):
    print(f"Processing task {i + 1}/{len(tasks)}")
    results.append(evaluate_single_task(task, tools, i))
```

Each pass calls `evaluate_single_task(task, tools, i)` and appends the outcome to `results`. A task starts only after the previous one has finished, so the ordered output Marcus sees is expected.